**How to prepare a Docker Compose upgrade of self-hosted Claude Managed Agents from 0.15.0 or earlier**

These steps matter if you run self-hosted Claude Managed Agents on Docker Compose, you are leaving release 0.15.0 or earlier, and you added Compose files or mounts of your own. The newer release stores its Compose files one directory deeper, in `compose`, and it uses different paths inside its containers. Without the edits below, the server can't locate your files.

Edit the new release's `.env`, `compose.config.yaml`, and Compose files:

1. Adjust relative paths in your own Compose files for the extra level. A path such as `./bin` becomes `../bin`.
2. Rename the server's service in your own Compose files from `cma-onprem` to `cma-server`.
3. Replace the container path prefix `/etc/cma-onprem/` with `/etc/cma-server/`.
4. Replace the container path prefix `/run/cma-onprem/` with `/run/cma-server/`.

Take care with steps 3 and 4 in `volumes:` lines. The part before the first colon is the host path, and the part after it is the container path. Only the container path gets the new name. If you rename the host side, Docker mounts an empty directory.

Keep a note of the old names in case you need to go back. Commands run during a rollback must use the names of the release you return to. On 0.15.0 or earlier, the Compose service that later releases call `cma-server` is `cma-onprem`. On 0.14.0 or earlier, the admin command is also different: type `cma-onprem-admin` where you would otherwise type `cma-server-admin`.